It is Tomás's first week on the CI rotation, and three vague complaints have landed in the channel. He needs to decide which ones count as a testing problem at all.

The example test-failures triage reference in Anthropic's On-Call Kit, which is fictional content meant to be replaced by a team's own, opens with four symptoms he can match against:

- Tests are failing across unrelated PRs, not just on one branch.
- Tests that should run are silently not running. The file calls this coverage gap "the quiet one".
- A single test is flaking at an elevated rate.
- CI is green locally and red in the pipeline, or the reverse.

The second symptom can come with a green pipeline, which is why the reference gives it a dedicated check. A complaint that fits any of the four belongs to this playbook.